MCP tunnels are a Claude Platform feature for reaching MCP servers that live inside your private network. The link between Claude and those servers uses an outbound-only connection. Because the connection is outbound-only, the setup works with no inbound ports open on the private network.